A property management app restarts its server overnight while an agent is scheduling repairs. On startup, the client reads the most recent idle event, answers the calls listed there, and moves on. In the morning, one plumber booking turns out to have been waiting the whole time.

The shortcut fails in a Claude Managed Agents session with async tools (beta, header `managed-agents-2026-04-01`). A call can wait on the client while its thread is `running`, so the latest idle event might not list it. A reconnecting client must not skip the calls in the event history. It lists the session's threads, lists each thread's events from the start, and works out from them which calls still wait for an answer. The plumber booking is found that way, even if the thread never went idle after making the call.